Personal Finance in Claude, Anthropic's feature for asking questions about connected bank and card accounts, lets a user unlink an account at any time. Once an account is unlinked, Claude can no longer see that account's data. Anthropic points users to its Privacy Center for more details.